**Is there a way to guess what I'll be asked at my debate and have short answers ready?**

Claude can predict common challenges from your position, identifying the 5-10 topics or questions you are most likely to face. It can then help draft response cards, which are concise prepared answers you practice until they feel natural. Try a prompt like this:

```
Based on my position, what are the 5 questions I'm most likely to get asked? For each one, draft a 30-second response that directly answers the question, uses evidence, and doesn't sound rehearsed. I want to practice these until they feel conversational.
```